**`BetaComplianceReviewCaseOrderBy`**

`BetaComplianceReviewCaseOrderBy` names the field by which the Claude platform's beta Compliance API sorts a list of review cases, the cases that Anthropic sends about flagged messages. It has two values. With `"created_at"`, the list is ordered by when Anthropic sent each case. With `"updated_at"`, it is ordered by when each case last changed.

```
BetaComplianceReviewCaseOrderBy = "created_at" or "updated_at"
```